**Supplying prewritten messages from an MCP server**

A Model Context Protocol (MCP) server can hold prewritten conversation content so that a connected client can request it and put it to use. That content takes the form of messages in the user and assistant roles, grouped into a set that the client retrieves by name. The MCP feature that defines such a set of messages is called a prompt, and a Python server declares one with the `@mcp.prompt` decorator.